# ARIA in Sequence: From Discord to Work Order

ARIA (Adaptive Runtime Intelligence) won the Best Use of Claude Managed Agents prize at Anthropic's Built with Opus 4.7 Claude Code hackathon. It turns the instincts of an experienced maintenance engineer into an affordable, fast-to-set-up AI system that watches factory machines continuously and generates custom diagnostics and repair plans the moment trouble appears.

## How the team built it

**The meeting.** Idriss Benguezzou and Adam Hnaien found each other in the hackathon's teammate-finding Discord channel. Benguezzou, a French industrial-software engineer with a Master's in data/AI, had already been mapping out the idea and most of its architecture. Hnaien is a self-taught engineering student experienced with Claude Code and multi-agent workflows. Both have on-the-floor industrial experience.

**Day two.** The pair spent the whole day planning on a GitHub Project board. Every milestone, issue and acceptance criterion was scoped before the first line of code.

**The rest of the week.** By their own estimate, Claude Code wrote about 80% of the raw lines. Domain logic and design decisions were made by hand: Benguezzou took threshold evaluation, the KB (knowledge base) schema and anomaly detection, and Hnaien took UX, visual language and ARIA's constellation concept.

## How a plant comes online

1. A maintenance engineer uploads a manufacturer's PDF.
2. The engineer answers four plain-language calibration questions.
3. Within 15 minutes, the plant is profiled.
4. Five agents watch live signals.
5. An agent that detects a failure, or predicts one is imminent, produces a work order analyzing component, failure mode, urgency, parts and intervention window.